The profile icon in Claude, which shows the user's initials in the bottom left corner, lets a person toggle between accounts after their organization enables single sign-on (SSO). It applies to users who have an existing Free, Pro, Team, Max or Ultra account on the verified company domain and who are added to the SSO application. They keep access to that earlier account and can move between it and the Team or Enterprise plan account. They can also close the personal account and bring over what can move.